**A rule's own `if` and a missing classifier answer**

In the Claude Approvals policy file, `.claude/approvals.yml`, a rule's own `if` is the condition under which the rule applies, and it can compare a classifier's answer:

```yaml
if: "repo/change_risk <= medium"
```

When that comparison has no answer, the **Claude Approvals** check fails, whoever approves, unless another part of the condition settles it. An override's `if` behaves differently in the same situation. There, Approvals stops reading at that override and applies the rule's own verdict.